The `/corporate-legal:customize` skill, in the corporate-legal plugin of Anthropic's claude-for-legal repository, sets a sequence for editing a practice profile. Claude first asks: "What would you like to adjust? Pick a section, or describe the change in your own words." It is then to show the current value, ask for the new value, explain what changes downstream, confirm, and write the change to the config. One of the skill's guardrails reads: "One change at a time. Don't re-ask the whole interview."